A platform engineer at a media company sees `"resources": []` for a session that he knows has something attached, and he suspects the attachment failed. The empty list can be normal. List Sessions for Claude Managed Agents on Amazon Bedrock (`GET /anthropic/v1/sessions`, beta) shows only memory store resources, so a session whose resources are all of other kinds has an empty list there. Even a memory store appears in short form, with its type tag and two IDs:

```json
{
  "id": "sesrsc_011CZkZB2nPq8yVxKdE4wQ1a",
  "memory_store_id": "memstore_01Wf3kQ8tZxB2mVr7HcJ4aNd",
  "type": "memory_store"
}
```

Here `id` identifies the resource, and `memory_store_id` identifies the attached store. To see every resource of every kind with all its fields, he retrieves the session itself.